Halfway through filling in a configuration file for a library catalog chatbot, a contractor reaches two blanks: the identifier of the app, and the address to which a customer's browser returns after approving. The values in Anthropic's sample code belong to the sample.

The chatbot is adopting Linked billing, in beta on the Claude API, in which a customer approves an OAuth app once so that Claude API requests can be billed to the customer's Claude organization. The two blanks are the app's client ID and its redirect URI. Both come from the app's page in the Claude Console. All of the Linked billing samples need them, whether SDK, CLI, cURL or requests to `auth.claude.com`, so the contractor substitutes the app's values for the sample's client ID and redirect URI throughout.